**How Novus Began at Pendo**

Pendo is a software company that provides product analytics and AI tools for understanding user behavior. Its product Novus detects and fixes usability issues in customer applications and runs on Claude Managed Agents, a suite of composable APIs for building and deploying cloud-hosted agents at scale.

The product had a very small founding team. Zain Lakhani, Pendo's Chief AI Officer, said in Anthropic's customer Q&A with the company that Novus started as him and Pendo's CEO building together. Working as a pair, they were able to ship production software with the Agent SDK.

Lakhani described that result as the thing that convinced Pendo "this was real." His reasoning rested on who the two builders were. One of them was also running the company, and the pair still managed to build and launch a product. From this he concluded that the barrier to entry is much lower than people think.

Anthropic's Q&A closes by describing the problem that Novus addresses. As teams ship faster with AI, it says, the gap between what is deployed and what is understood grows, and Novus exists to close that gap automatically. The Q&A also describes a division of labor. Claude handles the infrastructure, the reasoning and the tool routing, which lets Pendo's team focus on what it knows best: turning real user behavior into better products.